A lawyer opening this license memo sees the work-product header first, then the bottom line and the top-of-memo flags, before reaching the package-by-package blocks, which are grouped by severity. The remaining parts are a jurisdiction note, an outbound check that appears only when applicable, and approval routing at the end. That structure is the output template for `oss-review`, the skill Anthropic publishes in the `ip-legal` plugin of its claude-for-legal repository.